# Questions and answers: node firewall rules for sandbox pools

*Where do these rules apply?*
They are for nodes that run Claude Managed Agents self-hosted sandboxes and whose boot you control, meaning an EKS node group with your own launch template or your own Kubernetes. Load them at each boot ahead of the kubelet, for instance from a systemd unit that the kubelet's start depends on, so that an unprotected node never runs a sandbox.

```sh
for tables in iptables ip6tables; do
  $tables -w -t mangle -I PREROUTING 1 -i eni+ -m addrtype --dst-type LOCAL -m conntrack --ctstate NEW -j DROP
  $tables -w -I INPUT 1 -i eni+ -m conntrack --ctstate NEW -j DROP
done
```

*Why two rules?*
The `PREROUTING` rule catches a pod's connection to any address its node holds, NodePort and LoadBalancer node ports among them. The `INPUT` rule catches a connection that lands on the node after kube-proxy rewrites the destination.

*Do they break pod probes?*
No. The node's own probes of its pods pass both rules.

*Does `eni+` fit every cluster?*
It fits the AWS VPC CNI. Run `ip link` on a node to find another plugin's prefix. Keep the IPv6 pair even on IPv4 clusters, because pod interfaces carry link-local IPv6 addresses.

*When do sandboxes need an exception?*
They need one when the node holds an address they use. Insert `-j ACCEPT` rules ahead of each of the two drops:

| Setup | Accept |
|---|---|
| NodeLocal DNSCache | The cache's address on port 53, UDP and TCP |
| kube-proxy in IPVS mode | The cluster DNS Service's address on port 53, the `cma-dispatcher` Service's address on TCP port 8443, and an in-cluster server's Service address and port |

*Can one rule accept a whole address?*
It should not, since that exposes the kubelet as well. Write one address, one protocol and one port per rule.